**First action on a fresh Inference hooks settings page**

A new Claude Enterprise Inference hooks configuration greets you with a warning that prompts aren't being inspected yet, plus a **Requires endpoint** badge on the **Enforce verdicts** switch. Both remain until the address of your AI security server, the service returning allow or deny verdicts, has been saved. Have one `https://` URL ready, since no other scheme is taken, and leave headers and failure handling for later. Clicking **Configure** brings up **Set up endpoint**, which asks for the **Endpoint URL** alone.